Someone in a third-party (3P) Claude Desktop deployment who wants to be asked before Claude uses its web tools, or wants them blocked, can choose Always ask or Blocked for each tool. The controls sit under Connectors in the + menu and in Customize > Connectors, where v5.11492.0 placed Web search and Web fetch on 2026-11-12. Bedrock deployments show Web fetch alone. Limits from `disabledBuiltinTools` and `builtinToolPolicy` still hold, and no individual can relax them there.